"Invalid session ID, check for typos" is what a garden-supply wholesaler's lookup tool prints whenever a cloud Claude conversation fails to load. Staff paste IDs carefully and still see it.

The wording assumes too much. The Compliance API remote session messages endpoint, `GET /v1/compliance/apps/sessions/remote/{session_id}/messages` (Claude Enterprise only), returns 404 Not Found in four situations:

- The session is `pending`.
- The session does not exist.
- The session has been deleted.
- The session belongs to an organization that the Compliance Access Key cannot read.

Only one of the four matches a mistyped ID. A more accurate message says that the transcript is unavailable and names all the possibilities. When troubleshooting a correctly pasted ID, the developer should consider the session's status, whether it was deleted, and which organizations the key can read.